An application can leave its own message history alone and still invalidate earlier Claude reasoning. The content served at a URL may differ on a later request, an unpinned MCP tool list may shift mid-conversation, or a proxy may modify the request on its way to the Claude API. Each case changes what was already sent, so it counts the same as rewriting an earlier turn, the system prompt or the tool list. The mechanism affected is preserved thinking, the match required between replayed `thinking` blocks and their conversation on models such as Claude Fable 5.1.